`files` is one of three attachment arrays on a message returned by Get chat messages in the Claude Compliance API (Claude Enterprise only). It typically appears on user messages, where it holds the files and text attachments the user added, as claude.ai stored them: PDFs, images, spreadsheets, documents and pasted text, for example. It is not limited to user messages. On an assistant message, `files` can also include files that Claude gave the user from a session in the cloud. The array can be `null`.